On a holiday weekend, a long-haul truck driver named Marcus is heading toward a town where he hopes to get dinner and pick up a tire gauge. He doesn't trust the hours posted online, and he can't make calls from the road.

A phone call settles questions like these, and PlaceCall, a plugin in the Claude marketplace, makes such calls to US businesses with an AI caller. According to its listing, PlaceCall can be used to check whether a place is open, confirm hours or availability, ask a specific question, or book a table. At a rest stop, Marcus could confirm one call asking whether the hardware store is open that day and another booking a table at a diner, then read the results once they come back.